Nobody touched the conversation history in a chess-coaching site's backend, yet a long lesson with Claude was suddenly billed as if it were new. The only difference was that the developer had reworded one line of a tool definition.

Prompt caching on the Claude API explains the bill. The cache is a byte-exact match on the request's prefix, the run of content from the start of the request onward, and it reads that content in a fixed order:

```text
1. tools
2. system prompt
3. messages
```

A change at any position invalidates everything after it. Tools come first, so the reworded line also invalidated the system prompt and every message of the lesson. The affected part is written to the cache again instead of read. A 5-minute cache write costs 1.25x the input price, while a read costs a small fraction that differs by model.